Paying twice for a server tool is the risk in one Claude API recovery path. It arises under the server-side fallback beta, streaming or not, when the requested or a fallback model is later than Claude 5.5 and a refusal follows JSON output that missed your schema. Your own retry can then get a 400 error. If a server tool ran, pass that error to your caller; if none ran, send the request again minus the token. The token is the fallback credit token, and a refusal after a mismatched tool call carries none.